The tool names `search_medical`, `search_papers`, `list_datasets` and `fetch_source_record` all belong to a single Claude marketplace plugin for biomedical research and regulatory intelligence. Together they make up the four tools of Arca FDA, Trials & PubMed, which its description also calls Arca Life Sciences. Two of the four names begin with "search", one with "list" and one with "fetch".